Two jobs in a sailing route planner finish just after the developer's code dropped an empty Claude response. The last `user` message holds the "started" notice for the wind job and interim findings for the currents job. Should both blocks be overwritten?

Under async tools on the Claude Messages API, a message holds one result per call, and the two blocks need different handling when a final result arrives.

The wind block is that call's first running result (`status: "running"`). Replace it with the final result alone, and keep what identifies the work, such as the job ID:

```json
{ "type": "tool_result", "tool_use_id": "toolu_01", "content": "Job 48: best departure window is 06:00 to 09:00" }
```

The currents block is a progress update, a later result with interim output. Replace it with one block that has both outputs and the new result's `status`, or the interim output is lost. Applications that send `thread` should check that field's rules before changing an earlier message.